**Why a member with only Chat can end up with unified Claude**

A Claude Enterprise custom role might have both "Code execution and file creation" and "Chat and Cowork unified" switched off, yet its members can still receive unified Claude, the combined chat and Cowork experience, with its agentic capabilities. That happens once the organization passes its deprecation date for the separate chat and Cowork experience, provided it has such a date. From then on, Chat in any custom role is enough, and the Cowork, Cowork in the cloud, and unified switches cease to be individual capabilities. Admins can find the date in the email sent to them.